After adding several new event types to his MCP server, a backend developer notices that one of them is missing from what clients see, and he wants a complete inventory to find out why.

The `events/list` command of `mcpdo`, the experimental MCP Inspector connection client, gives him one:

```bash
mcpdo @my-server events/list
```

It walks every page of the server's event types, so he needs no pagination logic. Any type that was dropped because its `x-mcp-header` annotation is invalid appears under `excluded`, and that is where to look for the missing one. The command needs the MCP Events extension, defined for the 2026-07-28 protocol and later, so he must connect with `--era modern` (or `protocolEra: "modern"` in the catalog) to a server that advertises it. Otherwise it fails with `events_unsupported`.